A developer starts one Claude Code task, a program inside the company's network executes it, and a named destination connects the two. In Claude Code self-hosting (public beta, Team and Enterprise), the task is called a session. The executing program, comparable to a self-hosted CI runner, is called a runner. The destination, which is created in claude.ai admin settings and groups a set of runners, is called an environment. Self-hosting requires all three.